**Can uploading during pipeline setup affect people already using the plugin?**

*I'm partway through setting up a release pipeline with the Plugins API on Claude Platform, and the scan step is blocking. I assumed uploads were harmless until I promote something.*

That assumption doesn't hold yet. During setup, if the plugin is not pinned, members can lose it after an upload.

To look at the blocked scan again, repeat the pipeline step **Check the scan of the version you want served**. While the content scan is `processing`, you are also free to move to another version, with one restriction: not by uploading the same files. Whichever version you move to becomes the version you want served.